**Onboarding conversation: a spreadsheet analyst and its Allow/Deny gate**

A new engineer and her mentor opened `managed-agents/assistant-ui` in the `anthropics/claude-quickstarts` repository, a spreadsheet analyst that runs on Claude Managed Agents (beta).

"Where are the conversations kept?" she asked.

"In sessions. A session is a running agent instance, and it holds the transcript on the server side. In this app the sessions are the thread list."

"Then what does the front end do?"

"It renders the chat surface, using assistant-ui primitives. The session runs the agent loop, executes tools in a sandbox and streams events. A single reducer takes the session's event log and turns it into the messages and tool cards on screen."

She typed a question about a spreadsheet. "What happens on the platform now?"

"You sent a user event, so Managed Agents goes through five stages. It provisions a sandbox, runs the agent loop, runs tools, streams events, and finally goes idle."

A card appeared in the chat with a command and two choices. "Why am I being asked?"

"The agent wants to use bash. This app renders an inline Allow/Deny gate for every bash command before the command runs."

"Do the other chat quickstarts arrange things this way?"

"The arrangement of framework and session is common to all three. The ones for Vercel's Chat SDK and CopilotKit AG-UI also leave the loop, transcript and tools to a managed session and render its events. The thread list made of sessions, the one reducer and the bash gate are how this assistant-ui app is built."